**Where does a `managed` member's access come from?**

*A user record in our Claude Enterprise org shows `"role": "managed"`, but I don't see a permissions list on it. Where do I look?*

Look at the member's groups. Claude Enterprise uses role-based access control, shortened to `rbac` in Admin API paths such as `/v1/organizations/rbac_groups` and in scope names such as `read:rbac_groups`. The chain has three links: a member belongs to groups, each group has custom roles attached, and each custom role grants permissions. A member whose organization role is `managed` receives permissions through the custom roles attached to their groups. The group and custom-role endpoints exist only for Claude Enterprise organizations, and the API can read custom roles and their group attachments but cannot change them.